`surface` is a string field on `design_project_viewed`, a retired Compliance API activity type that may still appear in `GET /v1/compliance/activities` for past reads of Claude Design projects. It records the kind of read: "project" means the project was opened, "project_data" means its full contents were read or made readable, "file" means one file was read, "version" means a saved version of the files, contents included, was read, and "export" means an authenticated export was requested. Browsing version history that listed names without contents was not recorded.